`"display": "summarized"` is the opt-in, inside the Claude API `thinking` parameter, that makes thinking text visible in a response. It matters on Fable 5/5.1/5.2, Mythos 5/5.1/5.2, Opus 4.7+ and Sonnet 5+, where display defaults to omitted and thinking blocks arrive with empty text. This Python SDK request to Claude Opus 5.6 opts in:

```python
response = client.messages.create(
    model="claude-opus-5-6",
    max_tokens=16000,
    thinking={"type": "adaptive", "display": "summarized"},
    messages=[{"role": "user", "content": "Is 391 a prime number?"}]
)
```